The release checklist for a ferry-schedule chatbot has a row that nobody has filled in: "Which version of Claude's API do we talk to?" The bot is written in Rust, and its developer never chose such a value, so he is tempted to write "none."

That answer would be wrong, because every request to the Claude API uses an API version. The Anthropic Rust SDK (the `anthropic` crate) sends one with its requests, and the currently documented release sends `2026-10-21`. That date belongs in the row.

The checklist should keep this value apart from the crate's own version number, which follows SemVer as Cargo defines it. The date is tied to this release of the SDK. The Rust SDK is also in beta, so minor releases before version 1.0 can include breaking changes.